**Q: Zoom RTMS start event. One name or several?**

Several. RTMS, Zoom's way of streaming media to your server over WebSockets, announces its start with a webhook, and the event name depends on the product. The Zoom plugin for Claude lists three: `meeting.rtms_started` for Meetings, `webinar.rtms_started` for Webinars, and `session.rtms_started` for Video SDK sessions. A handler that serves all three products can check the incoming event against a list, as the plugin's example does:

```javascript
const RTMS_EVENTS = ['meeting.rtms_started', 'webinar.rtms_started', 'session.rtms_started'];
```

The payloads also differ by product. Meetings and Webinars carry `meeting_uuid`, while Video SDK sessions carry `session_id`.